Developers writing in Go, Java, PHP, Ruby, C#, TypeScript, or Python can have the Claude SDK retry a refused request on another model for them. All seven of those SDKs include the middleware for it, code that runs around each request and is set once on the client. The feature is client-side fallback, which is in beta and handles calls to the beta Messages methods.